Each entry in Claude Code's `sandbox.credentials.awsPairs` setting (user or managed settings) has `accessKeyIdVar`, `secretAccessKeyVar` and, optionally, `sessionTokenVar`. Every variable named there must be a whole-value `mask` entry in `sandbox.credentials.envVars`, with no `extract` or `decode`, and it can fill only one slot across all pairs. This example links three custom-named variables into one AWS credential for re-signing:

```json
{
  "sandbox": {
    "credentials": {
      "awsPairs": [
        {
          "accessKeyIdVar": "MY_KEY_ID",
          "secretAccessKeyVar": "MY_SECRET_KEY",
          "sessionTokenVar": "MY_SESSION_TOKEN"
        }
      ]
    }
  }
}
```